Context lifecycle levers are the three techniques Anthropic tested for managing an agent's growing prompt: context editing, compaction, and the prune. On the short 20-issue triage run on Claude Sonnet 5, whose baseline with prompt caching and input trimming (image resizing and tool search) was $0.42 USD a run, none of them paid. Context editing cost 73% more. Compaction ran once near the end of each run and cost 7% less, which is under the 10% that Anthropic's comparison counts as no change. The prune rewrote nothing, because no search result was over its 2,000-character threshold.